The UI Toolkit troubleshooting page of the Zoom plugin for Claude names four common reasons that a Zoom Video SDK UI Toolkit session doesn't join:

- The `videoSDKJWT` is missing or invalid.
- The JWT (JSON Web Token) has expired.
- The app uses Meeting SDK credentials or a Meeting SDK signature instead of Video SDK credentials and a JWT.
- The session name or passcode doesn't match.

These are listed as common causes, under the heading "Session Doesn't Join".